Noor launched a background Claude Code process at app boot and then checked on it. Her session-start script hadn't run, her local tool server wasn't up, and nothing from the project's instruction file had loaded. She assumed the launch was broken.

It was behaving as designed. She had called `prewarm()`, the alpha function in TypeScript Agent SDK v0.3.282 or later, which starts a spare process that isn't bound to a session. Four things wait until `claim()` is called on the spare:

* moving to the working directory passed to `claim()`
* running SessionStart hooks
* starting stdio MCP servers
* loading CLAUDE.md and git context

Noor sees those steps once she claims the spare for a project:

```typescript
const claimedQuery = spare.claim({
  prompt: "What files are here?",
  options: { cwd: "/path/to/project" },
});
```